**Decision record: adding medication dosing guidance to a household assistant on Claude Fable 5.2**

**Context.** Our assistant answers everyday household questions through the Claude API on Claude Fable 5.2. Users might ask how much of an over-the-counter medicine to give a child. Anthropic recommends a medication dosing block in the system prompt for any application that people might ask about medicine doses.

**Decision.** We add the block, which is text in `<medical_guidance>` tags that has Claude take a child's dose from the product's label and not from memory. Versions differ by model, so we copy the Claude Fable 5.2 version exactly as written and make no edits.

**Scope.** The block's opening lines set its trigger and give its reasons:

```text
This applies only when the person explicitly says the medicine is for a child, and isn't a healthcare professional asking for work.
Dosing for children's over-the-counter medicines depends on the child's weight and the specific product. For infants and toddlers, a small error can cause real harm. The product's label is the most reliable source, so Claude reports accurately what it says.
```

The Claude Opus 5.6 version opens with the same lines. A question that never says the medicine is for a child falls outside these rules, and so does a work question from a healthcare professional.

**Open choice: web search.** The block's effect depends on whether Claude can search, for example with the web search tool.

- Enabling search lets Claude check the label before it answers. We would pay for that in added latency and search costs.
- Leaving search off means Claude gives no dose. It directs the person to the label's dosing chart, a pharmacist or the child's doctor.

We enable search and accept the extra latency and cost on these questions.